**I set `mcpScheduledTaskApprovalLifetimeDays` to 7 and approved an upload in a normal task, yet my scheduled task still won't send files. Isn't one approval enough everywhere?**

No. In Claude Desktop on 3P 19.56994.0 or later, once the key is `1` or more, approvals given in other sessions don't count. Start a run of the scheduled task itself and approve the file exchange with the managed MCP server inside that run. The approval applies to that one scheduled task only and holds for the number of days in the key, seven in your case, even if `mcpPersistentAlwaysAllowEnabled` is `false`. Sending and saving are approved separately.

Any value of `1` or more also lets users save approvals in scheduled tasks for other connector tools and for deleting files in a folder.